A staff member on a Claude Team or Enterprise plan who deletes a conversation may assume that Claude has forgotten its contents. With memory on, that assumption is wrong: whatever Claude retained from the conversation remains after the chat is gone. To remove a remembered detail, the person deletes that individual entry from Claude's memory, which is a separate action from chat deletion.